**Q: I keep putting off cost work on our Claude API agent because I picture needing a huge test suite first, with hundreds of cases and tooling. How big does the eval really have to be?**

Much smaller than that. An eval for cost-optimizing an agent doesn't need to be elaborate: a few representative tasks with known-good answers are enough to catch regressions. The Claude Cookbook guide "Cost Optimization on the Claude API" (August 9, 2026) uses just ten insurance claims, each with a human-labeled correct verdict of `APPROVE`, `DENY`, `SUPERVISOR` or `FRAUD`. The agent's decision on each claim is compared with the expected label. Model outputs are nondeterministic, so run many trials rather than trusting a single pass.